Two parallel arrangements for collaboration had grown up in the Model Context Protocol (MCP) community: Discord channels managed by the Steering group (security, auth and agents, for example) and the semi-formal process of the "CWG Discord" (hosting, UI, tool-interfaces and search-tools, for example). The merger of the Discord communities under SEP-994 left three needs: one unified approach, a standard process for creating and eventually retiring groups, and a proper distinction between "working" and "interest" groups. Those needs motivated SEP-1302, created 2025-08-05.